`type: "mcp_tool"` is a hook type in Claude Code, Anthropic's agentic coding tool for the terminal. It was introduced in version 2.1.118. A hook declared with this type can invoke MCP tools, the tools that MCP servers provide, and it invokes them directly. The declaration in the hook reads:

```text
type: "mcp_tool"
```